**`WorktreeCreate` and `WorktreeRemove`**

`WorktreeCreate` and `WorktreeRemove` are TypeScript-only hook events in the Claude Agent SDK. `WorktreeCreate` fires when Claude Code needs a worktree; your callback creates it instead of git and returns its path in `hookSpecificOutput.worktreePath`. `WorktreeRemove` fires when a worktree that a `WorktreeCreate` hook created is being removed, and a typical callback cleans up workspace resources.